A research lead at an aid agency holds a large collection of interview notes and open-ended survey answers, and he is asking which AI tool peers have found useful for material made of words more than numbers. Prosper Global, a humanitarian organization that ran a 13-team Claude pilot, has a view. Nayid Orozco, its AI Solutions and Delivery Manager, told Anthropic that Claude in particular is well suited to helping the humanitarian sector use the learning from its own work. The reason Orozco gave is that Claude is strong in three areas: operational research, learning work, and analyzing qualitative datasets. Orozco added that this is exactly the kind of data learning Prosper Global's work depends on. Among the organization's heaviest Claude users is its monitoring, evaluation, and learning (MEL) team.